# Questions about configuration in the Chat SDK × Managed Agents quickstart

These answers cover the research-analyst demo in `managed-agents/chat-sdk` of `anthropics/claude-quickstarts`, which joins Vercel's Chat SDK to Claude Managed Agents.

**Where do the agent and environment IDs come from?** `npm run setup` prints `CLAUDE_AGENT_ID` and `CLAUDE_ENVIRONMENT_ID`, and you copy both into `.env`. The full local order of commands is:

```
cp .env.example .env
npm install
npm run setup
npm run dev
```

Anthropic auth is added right after the first command, the two IDs after the third, and the fourth serves the chat at `http://localhost:3000`.

**Which versions are required?** Node must be 22.9 or later, and `@anthropic-ai/sdk` must be 1.0 or later.

**I logged in with `ant auth login`. Does that work once deployed?** No. Those CLI credentials exist only on your machine. A deployed host needs `ANTHROPIC_API_KEY`, `CLAUDE_AGENT_ID` and `CLAUDE_ENVIRONMENT_ID` set as env vars or secrets on the platform.

**How does a missing variable show up in a deployment?** A deployed host mounts `deployedApi()`, the deployment variant of the app's API routes. It returns a 500 with the name of the absent variable, which replaces a failure deep inside the SDK on the first call.

**Does it matter when the secrets are loaded?** Yes. The Anthropic client in `src/managed-agents.ts` reads `process.env` at module scope, meaning when the file is imported. The host therefore has to place the secrets in `process.env` before imports run.

**What if the runtime is not Node?** Enable the platform's Node-compat env shim, so that the secrets are in `process.env` before the imports run.